**Code review: a WIF provisioning script for the Claude Admin API**

The pull request moves a team's Workload Identity Federation (WIF) setup into infrastructure as code with the Python SDK. The team originally configured GitHub Actions through the Claude Console's **Connect workload** wizard. The submitted script:

```python
# Auth: Admin API key
client = anthropic.Anthropic()

issuer = client.organization.federation.issuers.create(
    name="github-actions",
    issuer_url="https://token.actions.githubusercontent.com",
    jwks={"type": "discovery"},
)
```

**Comment 1: the credential.** The first line plans on an Admin API key. The federation and service-account endpoints do not take those keys, so `x-api-key` authentication is not an option here. Supply an OAuth token with the `org:admin` scope.

**Comment 2: the client.** `anthropic.Anthropic()` with empty arguments is correct. The SDK sends whatever access token is in `ANTHROPIC_AUTH_TOKEN`, and in CI configured for federation it runs the exchange itself. Only a curl job would have to mint its own token and place it in that variable.

**Comment 3: the create call.** The arguments are the right ones for registering GitHub Actions as an issuer (an OIDC identity provider record) with JWKS discovery. This organization already has that issuer from the wizard, though. Wizard-made issuers, service accounts and rules should be listed and imported into infrastructure-as-code state, not built again. Suggested replacement:

```python
client = anthropic.Anthropic()

for issuer in client.organization.federation.issuers.list(limit=20):
    print(f"{issuer.id}: {issuer.name}")
```

**Comment 4: retiring an issuer.** For an issuer the team no longer wants, call `client.organization.federation.issuers.archive("fdis_01ABCDEFabcdef0123456789XY")`. The returned issuer has an `archived_at` value that the script can log.